Having just finished rating a credit scoring tool, a bank's AI governance counsel asks what she should do with the result. A label alone does not tell her what comes next.

Step 3 (Recommendations) of the classification walk-through in the `/ai-inventory` skill, part of the ai-governance-legal plugin in anthropics/claude-for-legal, tells Claude to offer three next steps. The first is to walk through the system's EU AI Act obligations, which Claude does in conversation and does not derive from a table. The second is to run `/ai-governance-legal:aia-generation` to produce a full impact assessment. The third is to set a next review date, which Claude adds to the inventory.

The skill phrases the last offer as: "Want to set a next review date? I'll add it to the inventory."